**Forced tool use when the wait tool is declared**

Forced tool use makes Claude call a tool, and the Claude Messages API supports it with async tools under the usual conditions: the model and the thinking setting must both allow forced tool use. One caution is specific to async tools. The wait tool, which Claude calls to wait on running work, is among the tools that a forced choice can select. A handler for forced responses should therefore be ready for a wait call.